# An annotated capture of one Claude Managed Agents webhook request

Suppose your server logs an incoming webhook from Claude Managed Agents, the beta agent product on the Claude API and Claude Platform on AWS. The request carries three webhook headers and this body:

```json
{
  "type": "event",
  "id": "whe_9d5c1f7e...",
  "created_at": "2026-03-18T14:05:22Z",
  "data": {
    "type": "session.status_idled",
    "id": "sesn_01XYZ...",
    "organization_id": "8a3d2f1e-...",
    "workspace_id": "c7b0e4d9-..."
  }
}
```

**Headers**

- `webhook-id` repeats the body's top-level `id`, here `whe_9d5c1f7e...`. If this request is retried, the value doesn't change.
- `webhook-timestamp` marks the moment this particular attempt was signed. A retry gets a fresh one.
- `webhook-signature` is what the receiver verifies.

**Body**

Every event type uses this same structure. The outer `type` here is `event`, while the kind of occurrence sits in `data.type`. The `data.id` field names the resource, a session in this capture, and `organization_id` and `workspace_id` accompany it. The `created_at` field says when the event happened. The Java and PHP SDKs expose it as `createdAt`, and C# and Go as `CreatedAt`. To record when the session went idle, read this field, since the timestamp header describes only the delivery attempt.

**Verification**

Before trusting any of it, pass the request to the SDK helper, which checks the signature and parses the event in a single step. Its name is `unwrap()`, or `Unwrap()` in Go and `verify()` in Rust; the C# SDK is the one exception without it. The helper reports an error for an invalid signature and for a payload more than 5 minutes old. Retries aren't rejected by that freshness check, because each one is stamped anew.